**Q: Shopify store plus some Square orders. What does business-pulse (Anthropic's Small Business plugin) pull from each?**

From Shopify, when connected, the business-pulse skill reads orders, revenue and the sales trend with `list-orders` and `run-analytics-query`, comparing this 7 days against the prior 7. It also filters `list-orders` to unfulfilled orders that are past their promise date and puts those orders on the watch list by name. For Square, when connected, fulfillment issues come from the Square orders API, reached through `make_api_request`. Square fulfillment problems receive the same watch-list treatment as Shopify's, so late orders from either platform are named.